**Q: Can I tell from a Zoom API response how much quota I have left?**

You can read it from the headers. According to the Zoom plugin's rate limiting guide in Anthropic's knowledge-work-plugins repository, every Zoom API response includes rate limit information:

- `X-RateLimit-Category`: `Light`, `Medium`, `Heavy` or `Resource-intensive`.
- `X-RateLimit-Type`: `QPS` for a per-second limit, or `Daily-limit`.
- `X-RateLimit-Limit`: the maximum requests in the current window.
- `X-RateLimit-Remaining`: the requests remaining.

The guide's example of a normal response shows a Medium call with 55 of 60 requests left:

```
X-RateLimit-Category: Medium
X-RateLimit-Type: QPS
X-RateLimit-Limit: 60
X-RateLimit-Remaining: 55
```